A robotics club's teaching platform prepares one Claude Managed Agents (beta) environment per student team and fires all twelve setup requests at once. Some are refused, although twelve calls is nowhere near any per-minute figure the developer remembers.

Environments form a separate rate limit group with two ceilings, both scoped to the organization: 60 requests per minute and at most 5 concurrent. The group covers all operations on Environments, so listing and retrieving count along with creating. Twelve simultaneous requests pass the first ceiling's test and break the second.

The remedy is a queue that keeps no more than 5 Environment calls in flight and no more than 60 per minute. The groups for Agents, Sessions and Vaults differ: they allow 300 requests per minute for creates and 600 for other operations, with no maximum concurrency listed.